An FX strategist writing a morning note needs to describe the overall level of option volatility and also its shape across strikes. She asks which figures an automated analysis will pull out for her.

The `/analyze-option-vol` command in the LSEG Financial Analytics Plugin, found in Anthropic's anthropics/financial-services repository, generates a volatility surface in its second step and extracts three things from it:

- ATM (at-the-money) vol at each tenor, which gives the level across expiries.
- The 25-delta risk reversal, which compares the vol of 25-delta calls and puts.
- The 25-delta butterfly, which compares those 25-delta vols with ATM vol.

For her currency pair the surface comes from `fx_vol_surface`; equities, indices and futures use `equity_vol_surface`, and the same three measures are extracted. The command's final report includes a vol surface summary table.